A veterinary clinic's appointment assistant resends refused requests to a second Claude model with the refusal's token. The developer has compared bodies and headers, still can't explain the rejections, and is drafting a support message. So far it contains one screenshot of the failing call.

The problem concerns fallback credit, a beta Claude Platform feature (header `fallback-credit-2026-07-01`) that lets a refused request be retried on another model without paying to cache the conversation twice. Two calls are involved: the one that was refused and produced the token, and the retry that tried to redeem it. Support should receive the request IDs of both, the refusal's and the retry's. If the app records an ID only for calls that return an error, the developer should start logging it for the refused call too, so the pair is at hand.